An account manager inherits a long-standing client on Monday from a colleague who has left. Years of conversations shaped the relationship, and he was present for none of them. An HR colleague down the hall has a similar problem with every new starter.

Raphael Allstadt, co-founder and CEO of the meeting intelligence company tl;dv, described both situations in the Claude case study on tl;dv, as a vision of AI changing how organizations onboard people and transfer knowledge. A person joining a new company, he imagined, would be up to speed on everything they needed to know with a few summaries. Someone taking over a customer account would instantly understand the full context "as if you've been serving them for years." Allstadt framed this as a goal: "That's the future we're building with Anthropic."